A design-system engineer is building a custom multi-select control for his company's component library. Before his coding agent writes the selection logic from scratch, he wants it to check whether the Vuetify ecosystem already has a headless building block for the job.

Vuetify MCP, the official hosted Model Context Protocol server for Vuetify, covers Vuetify0, the headless composable/component surface. Its listing on the Claude marketplace suggests pulling "a v0 selection/form primitive before inventing one." Five tools cover Vuetify0:

```
get_vuetify0_component_guide
get_vuetify0_component_list
get_vuetify0_composable_guide
get_vuetify0_composable_list
get_vuetify0_exports_list
```

The agent can start with the list tools to see which components, composables and exports exist. If something fits, it can then read the matching component or composable guide before writing any code of its own.